No access yet, and no obvious way to reach the terms? The cause may be that your company hasn't applied, in which case the portal card reads **Apply**. It may have applied already, so the card reads **View**: open the application's page, click **Finish setup** if it's there, and otherwise wait for the decision. Anything else, including being unable to open the portal, goes to your Anthropic account team or to support. All of this is read from the Verification Portal's **Enterprise Frontier Safeguards** card, for the beta on Claude Models on Google Cloud (Anthropic managed).